A tool definition sent to the Claude API includes a schema, and that schema is checked as part of parameter validation. If it is invalid, the API rejects the request with HTTP 400 and the error type `invalid_request_error`. Like other 400 errors, this one is not retryable: the schema in the tool definition must be corrected before the request is sent again.